Priya builds a tool for a property management company. Her app sends Claude one long block of text that holds a request to draft a tenant notice, followed by a lease pasted directly underneath. She wants Claude to see clearly which text is her request and which text is the lease it should read.

On Claude Platform, XML tags fit this job. XML tags are labels in angle brackets, such as `<new_policy>`, that show Claude what each part of a prompt is. They help when a prompt has several parts, for example your instructions plus a document. Priya can label her two parts like this:

```text
<instructions>
Draft a short notice to the tenant based on this lease.
</instructions>

<lease>
(text of the lease)
</lease>
```

Each label tells Claude whether it is looking at the request or at the lease.